`invalid_grant`, returned by the Linked billing code exchange (Claude Platform OAuth, beta), means one of four things: the redirect URI was wrong, the PKCE code verifier was wrong, the code had expired, or the code was already used. The first two mistakes use up the code, which forces the customer to approve your app again. A timeout is a separate case with its own remedy: send the same code one more time.